**Q: I don't really know TypeScript. I heard I can just ask Claude Code to build a mod for me. Is that true?**

It is. Mods are small TypeScript functions that change how Claude Code works, and there are two ways to get one of your own: write it yourself, or ask Claude Code to create it. Anthropic's October 1, 2026 announcement describes the second route as using Claude Code to mod Claude Code. When you ask for a mod, Claude can write the TypeScript, install the mod, and hot reload it in the session you are already working in. For building mods yourself, Anthropic offers a getting started guide and documentation.